Staging and production at a concert ticketing startup belong to different workspaces, and its C# service, which writes event blurbs through Claude Platform on AWS, must point at the right one in each deployment. The Anthropic C# SDK covers this platform with the `Anthropic.Aws` NuGet package, available in beta, and the class to use is `AnthropicAwsClient`. The workspace can be supplied in either of two ways: set `WorkspaceId` on the client in code, or set the `ANTHROPIC_AWS_WORKSPACE_ID` environment variable. For this startup the environment variable fits well, since each deployment can carry its own value while the code stays the same. `Anthropic.Bedrock` is a different package, meant for Amazon Bedrock.